Claude for Excel, used alongside the rest of the Claude for M365 suite and paired with fund-administration skills, is the tool that Anthropic's guide "The AI investment firm" considers suited to fund finance work such as the month-end close and shadow net asset value (NAV) calculations. The guide gives two reasons for the fit: the work follows set rules in Excel, and it gets audited.